**Why vector scores and BM25 scores can't be combined directly**

A vector index and a BM25 index both return scores with their results, but those numbers come from different scoring mechanisms. In the example from Claude Academy's "Claude with Amazon Bedrock" course, one result table shows 0.234 at rank 1 while the other shows 0.184. Directly combining such scores does not work for a hybrid retrieval-augmented generation (RAG) pipeline. The course merges the semantic and lexical result lists with a different technique, called Reciprocal Rank Fusion (RRF).